Settings files, such as `.claude/settings.json`, hold permission rules, hooks and other Claude Code configuration. An agent built with the Claude Agent SDK reads them too. With default options, in TypeScript or Python, it loads the same user, project and local settings files that the Claude Code CLI loads. To narrow that set, list the wanted sources in `settingSources` (TypeScript) or `setting_sources` (Python) on the options object.